Rafael's Python MCP server queries a database and will be reached remotely by several clients. He wants to know which of the fancier FastMCP capabilities he actually has to use.

The Advanced Features checklist in the mcp-builder skill's Python MCP guide (anthropics/skills) applies only where applicable. It lists five items: context injection for logging, progress or elicitation; resources registered for appropriate data endpoints; lifespan management for persistent connections; structured output types such as TypedDict or Pydantic models; and an appropriate transport, either stdio or streamable HTTP. Rafael's database connection calls for lifespan management, which keeps resources alive across requests. His remote, multi-client setup matches the guide's use for streamable HTTP, while stdio is the default for local tools:

```python
mcp = FastMCP("example_mcp", lifespan=app_lifespan)

if __name__ == "__main__":
    mcp.run(transport="streamable_http", port=8000)
```